**Seeing where your product wins and where it is exposed**

A product team that needs to know its advantages over rivals, its weak spots and its competitors' recent releases can get all three from one workflow in Claude Cowork. Claude compares the products on features and positioning in a matrix, then writes a gap brief alongside it. Claude Academy teaches this workflow under the title "Competitive teardown and positioning gaps."